Every Monday a community manager for a blockchain game shares usage numbers with her team. She already has several saved queries in Allium Explorer, and she wants them arranged on one page, with the layout changed when the team's priorities shift.

The Allium plugin for Claude includes dashboard-design for this job. Its description in the Claude marketplace says it builds and updates Allium Explorer dashboards with `set_dashboard`, and that it is used when the user wants a dashboard created, edited, or laid out from Explorer queries. Her request touches all three cases over time: creating the Monday dashboard, editing it later, and arranging her Explorer queries on it. She asks Claude for the dashboard, and dashboard-design does that work through `set_dashboard`.